An administrator runs her team's Claude Code inside a sandbox, and people complain that each sign-in makes them copy a code from the browser and paste it into the terminal. They see the notice `The browser can't return the sign-in to Claude Code automatically` and want the hands-off flow back.

The automatic browser return works only when Claude Code can listen on `127.0.0.1`, because the browser delivers the sign-in result to a port there. Her task is to check that the sandbox's policy allows listening on local ports, and then have people sign in again.

Suppose listening should work in that environment and the notice still shows up. In that case she runs `/feedback` in Claude Code, so that the report includes her environment details.